**Design note: accounts that need Anthropic's input before ZDR changes on Amazon Bedrock**

Offering zero data retention (ZDR) to end customers, the customers a company serves with Claude, operates at the AWS account level on Amazon Bedrock. An opted-in account gets ZDR on all of its requests to the models in AWS's program. That set of models might be smaller than the set your terms cover, which is one reason a model check follows opt-in. The account-wide reach also shapes the layout: internal company usage and ineligible end customers go to another account, which you don't opt in.

The conversation with your Anthropic account team comes first. List the AWS accounts you intend to use and flag any that serve Claude Fable. For a flagged account, don't opt in until the team replies. Ask, too, whether your company can offer ZDR and whether previously accepted terms already cover it.

Later comes the retention mode. In each region in use, an account with ZDR is set to `none`, so that Amazon Bedrock refuses models that would keep requests or responses. Beforehand, models are checked with the request titled "Check a model's effective mode and allowed modes" in AWS's data retention guide; only `bedrock-mantle` offers it. Accounts without ZDR skip this step.

Two cases are exceptions. Where an account or project serves Claude Fable, leave the mode alone and contact the account team, as `none` can block Claude Fable. Where it was set up for Enterprise Frontier Safeguards, ask the team before changing the mode. An account already serving end customers with Enterprise Frontier Safeguards shouldn't be picked for ZDR in the first place.